An enterprise admin whose organization works with Amazon Bedrock, Google Cloud Vertex AI, or Microsoft Foundry can connect Claude's Microsoft 365 add-ins through that platform. Connecting through an LLM gateway is the fourth available route. These connections make up the third-party platform deployment option of Claude for M365, the add-ins that place Claude inside Excel, PowerPoint, Word, and Outlook.